**Claude Code: full tool name for the Claude Platform docs search?**

In Claude Code, the full name of a Claude Platform docs MCP server tool begins with `mcp__`, followed by the name of the server. For a server named `claude-platform-docs`, the search tool appears as:

```
mcp__claude-platform-docs__search_docs
```

That name is one example, since the middle part is whatever the server is called. What identifies the Claude Platform docs MCP server is that its name contains `claude-platform`. The full name is therefore a handy check in Claude Code: a `search_docs` tool whose server portion lacks `claude-platform` comes from some other server.